**Choosing a Troubleshooting Command in Living World Kit Lite for RPG Maker**

Living World Kit Lite for RPG Maker, a Claude marketplace plugin by oasis-b, offers several ways to investigate a problem in an RPG Maker MV or MZ game. The right choice depends on how much the developer already knows about the problem. The descriptions below follow oasis-b's listing.

**The developer has no particular suspect and wants bugs found.** The command for this case is `/bug-hunt`. It finds bugs in the RPG Maker project and explains how to fix each one in the editor.

**Something specific fails to happen.** When the trouble centers on one switch, variable, item or quest, `/trace` fits. It follows that element through the whole game and finds why something does not happen.

**The project's own plugins are in doubt.** For this there is `/plugin-audit`, which checks the plugin list of the RPG Maker project for order problems and conflicts. It also summarizes what each plugin on that list does.

**The developer has a question about the project.** Alongside its slash commands, the plugin includes a skill called `rpg-maker-project`. It is meant for situations such as working on an RPG Maker MV or MZ game, asking how a part of the project works, wanting bugs found, or asking why a door, event, switch or quest behaves differently from what was expected.

In terms of scope, `/bug-hunt` addresses the project broadly, `/trace` follows a single element across the game, and `/plugin-audit` concentrates on the plugin list.